Exit status `1` with verification failures on events in a newer leaf format, while leaves in older formats keep passing, is what an outdated verifier produces once an Access Transparency log (beta) moves to a leaf version it does not know. Having no optional fields does not spare an event. The fix is a release that rebuilds that version, pointed at your existing `--state` file. The reported failures then go away and append-only checking carries on from the end of the previous run. This is how `axt-verify` behaves across a leaf version change.